An email from a meeting-notes vendor lands in the inbox of a developer at a furniture manufacturer. The vendor's product runs on Claude, and the email asks her company to apply to Anthropic for different handling of the requests it sends through that product. Her counterpart at a sister company heard about this and wants the same, though no vendor has contacted him.

They take different routes on Claude Platform. She applies from the vendor's link. That route is for a company that uses Claude inside a software vendor's product, such as a coding assistant or customer support tool, and whose vendor asked it to apply for zero data retention or Enterprise Frontier Safeguards (EFS, in beta).

Because no vendor asked him, he follows the regular "Apply for Enterprise Frontier Safeguards" process instead.